A wedding photographer opened a HubSpot account last week and has not added anyone to it. During setup she wants to see which enquiries she should call back first.

The smb-onboard skill in Anthropic's Small Business plugin checks for this before running `lead-triage`, the recipe that ranks open leads as a first demonstration of value. It tells Claude to count contacts with a single `search_crm_objects` call, using limit 1 and reading the `total` value. A total of zero means the recipe would rank an empty list.

In that case the skill has Claude say so in one line and offer `manage_onboarding` with the action `SET_GOAL`, which starts HubSpot's own setup. The recipe runs only once contacts exist. The photographer has a second route: if she prefers, she can paste a list of leads, and `lead-triage` runs on that list instead.